Argument order flips between adding and removing Claude Enterprise group members with the Python SDK for the Admin API. Adding puts the group ID first and names the person with `user_id=`. Removing puts the user ID first and names the group with `rbac_group_id=`. Copying one call's shape to write the other therefore gives the wrong arguments. Under `client.beta.organization.rbac_groups`, the two methods are `members.add` and `members.remove`:

```python
client = anthropic.Anthropic()
group_id = "rbac_group_01UvWxYzAbCdEfGhIjKlMn"
user_id = "user_01AbCdEfGhIjKlMnOpQrSt"

client.beta.organization.rbac_groups.members.add(group_id, user_id=user_id)
client.beta.organization.rbac_groups.members.remove(user_id, rbac_group_id=group_id)
```